**Session breaks when an iOS app changes between background and foreground**

If a Zoom contact-center session on iOS breaks as the app goes to the background or returns to the foreground, the SDK has not been receiving the app's lifecycle callbacks. This diagnosis appears in the partner-built Zoom plugin for Claude, on the iOS troubleshooting page of its contact-center skill. The remedy listed there is to forward those callbacks by taking the app delegate lifecycle methods and wiring them to `ZoomCCInterface`.